Someone at an agency who receives a replacement computer can take their Claude Desktop work along in a zip file, exported on the old machine and imported on the new machine. Three conditions apply. The organization has to allow it, Claude Desktop has to be up to date on each machine, and the operating system has to match on both. In Claude for Government, this is the optional Move to a new computer feature, which your administrator can turn on.